A scheduled deployment lets a Claude Managed Agents agent begin its own sessions. The timing comes from a cron schedule: the deployment runs the agent according to that schedule, and the agent starts sessions by itself. A job that repeats at set times, for example a weekly summary task, is the kind of work that a cron schedule describes.